**Glossary: terms for sizing a structured outputs request on earlier Claude models**

*Structured outputs.* The Claude API feature that constrains Claude's output to a JSON schema. It has two forms: JSON outputs, where the response follows the schema, and strict tool use, where a tool's input does.

*Earlier models.* For this feature, the group made up of Claude Mythos Preview and every model whose version number is 5.5 or lower. Claude Haiku 5.5 and Claude Fable 5.2 are both members. One visible trait of the group is that structured output streams in smaller pieces than it does on later models. The numeric limits below describe these models.

*Strict tool.* A tool defined with `strict: true`. One request can carry 20 of them at most. Tools without strict mode are outside the count, so a request with 20 strict tools and several non-strict ones stays within this limit.

*Optional parameter.* Any parameter whose name is absent from `required`. The ceiling is 24 per request.

*Union-type parameter.* A parameter declared with `anyOf` or with a type array:

```json
{ "type": ["string", "null"] }
```

All strict schemas in a request share an allowance of 16 such parameters. Unions are especially expensive because their compilation cost is exponential. Allowing `null` on a property makes it a union, so each nullable property spends one of the 16.

*Complexity limits.* The collective name for the three numbers above: 20 strict tools, 24 optional parameters and 16 union-type parameters. They are measured on the combined total of the strict schemas in one request.

*Additional internal limits.* Further constraints that apply alongside the three published numbers. Staying under 20, 24 and 16 satisfies the published limits only; the internal ones are still in force.